Priya, a payroll analyst, selects **Connect Claude account** in Slack so that she can start using Claude Tag, Anthropic's Claude agent in Slack. Her browser opens a claude.ai page titled **Can't access this organization**, with this message: "You don't have access to this organization or it doesn't meet the requirements for Claude for Slack. Contact your organization admin to request access."

Her company's Slack workspace is connected to a Claude organization, and the connect link opens claude.ai already pointed at that organization. The most common cause of this page is that the claude.ai account signed in on the browser where the link opened isn't a member of that organization. Priya had a personal claude.ai account signed in on that browser. The address after **Signed in as** on the page shows which account is in use, so she checks that address first.